`AnthropicSseException` and `AnthropicIOException` are two members of the `AnthropicException` family in the Anthropic C# SDK (anthropics/anthropic-sdk-csharp). The first, whose name refers to SSE (server-sent events), represents an `error` event arriving inside an otherwise successful stream. The second represents a transport failure and wraps the underlying `HttpRequestException`. The client counts an `AnthropicIOException` as retryable.